A snowplow routing assistant parses Claude's stream by hand in Python and crashes with a `KeyError` near the end of each weather lookup. Its code looks for the token count and the reason for stopping in the same nested object.

The two values sit at different levels. The closing `message_delta` event of a streamed tool call on the Claude Messages API looks like this:

```json
{"type":"message_delta","delta":{"stop_reason":"tool_use","stop_sequence":null},"usage":{"output_tokens":89}}
```

`stop_reason` is inside `delta`, next to `stop_sequence`. The `usage` object is a sibling of `delta`, at the top level of the event. With that JSON parsed into a dictionary named `data`:

```python
data["delta"]["stop_reason"]    # "tool_use"
data["usage"]["output_tokens"]  # 89
```

The value `tool_use` is the condition for running the tool call. A stream contains one or more `message_delta` events, followed by `message_stop`.